A travel agency's dashboard turns scan findings into friendly sentences through a lookup table. On one server every lookup misses, because the codes arrive spelled with dashes. In the Claude Enterprise Plugins API, a request that sends the `ce-plugins-2026-09-01` beta receives the `warn` and `fail` values of `content_scan.reason` with hyphens in place of underscores, so `credential_exposure` becomes `credential-exposure`. Normalizing the spelling before the lookup fixes the table. The dashboard also needs to know what `reason` means in each state. When `assessment` is `warn` or `fail`, it names the main concern, or is `null` if the scan reported none. When `status` is `errored`, it explains why there is no `assessment`. In every other case it is `null`, so an empty reason alone does not show that a plugin passed.